**Reference entry: Get Activity Summaries in the Claude API**

The Claude API documentation on platform.claude.com has a page titled "Summaries" among its organization analytics pages. It describes an operation named Get Activity Summaries. An operation of this kind is identified by an HTTP method and a path, which together make up the endpoint that a client calls:

```
GET /v1/organizations/analytics/summaries
```

The method is GET, the HTTP verb that a client uses to retrieve data. The path has four segments, in this order: `v1`, `organizations`, `analytics` and `summaries`. Both `organizations` and `summaries` are plural, and the path as documented contains no placeholder to fill in.

Anthropic's documentation describes the endpoint in one sentence: "Get organization-wide activity summaries for a date range." That sentence sets two boundaries on the result. The first is scope, since the summaries cover activity across the whole organization. The second is time, since the summaries apply to a range of dates.

The reference page is at https://platform.claude.com/docs/en/api/organization/analytics/summaries. Its address uses the singular `organization`, while the API path uses the plural `organizations`.